A no-code tool for small gyms has a form where owners set up a class-booking assistant. The developer must decide which inputs get a required asterisk and where to record which gym owns each assistant.

Behind the form is Claude Managed Agents (beta), where an agent is a reusable, versioned configuration. Only two fields are required: `name`, a human-readable name, and `model`, the Claude model that powers the agent. The remaining fields are `system`, `tools`, `mcp_servers`, `skills`, `multiagent`, `description` and `metadata`.

The gym's identifier fits in `metadata`, which holds arbitrary key-value pairs for your own tracking. A sentence such as "Books spin and yoga classes" fits in `description`, which says what the agent does. The form therefore needs to enforce just the name and a model such as `claude-opus-5-6`.